A webhook receiver that already handles child threads in Claude Managed Agents (beta) gets thread webhooks for the threads of a workflow run in the same way. A workflow run is an execution of an agent-written program that runs many agents. On streams, a run thread's events are split. Its creation and its running, idle and terminated statuses reach the session's primary stream as `session.thread_created`, `session.thread_status_running`, `session.thread_status_idle` and `session.thread_status_terminated`. Its message events don't, so reading them means opening the thread's own stream.